**Live workbook tools take priority in Cowork plugin mode**

Review checkpoints on the user's own live workbook are what the `mcp__office__excel_*` tools offer in Cowork plugin mode, where an agent from Anthropic's financial-services repository is installed as a Claude Cowork plugin. Whenever those tools are available, they are the ones to use for Excel work. Writing a file to disk is only the fallback for headless runs, and that fallback role belongs to the earnings-reviewer plugin's xlsx-author skill, which itself says to step aside in this case.